**List Models with curl on the Claude API**

List Models is the Claude API endpoint `GET /v1/models`, which returns the models available for use, with more recently released ones first. Calling it from curl takes the URL `https://api.anthropic.com/v1/models` and, in this example, two headers. The `anthropic-version` header is set to `2026-10-21`, and the `Authorization` header carries the API key as a bearer token read from the `ANTHROPIC_API_KEY` environment variable:

```bash
curl https://api.anthropic.com/v1/models \
    -H 'anthropic-version: 2026-10-21' \
    -H "Authorization: Bearer $ANTHROPIC_API_KEY"
```